While writing an onboarding guide for new analysts at a logistics company, IT administrator Hana reaches the part about the Claude Console. Several past hires asked her whether they could change how bright or dark the interface looks, and she wants to list the available choices accurately rather than tell people to poke around.

The Claude Console handles this through its Appearance setting, which controls the color mode. There are three options to list: System, Light, and Dark. That short list answers the question that the analysts kept asking.

Hana adds two lines to her guide. The first names the three color modes exactly as they appear: System, Light, Dark. The second tells readers to log in to their Console account, visit platform.claude.com/settings/general, and select one of the three under Appearance.